# Handoff letter to the engineer taking over our research agent

Welcome aboard. The agent is written with the Python SDK, calls Claude Sonnet 5.6 through the Messages API, and shows progress updates as a status line. Those are the short notes that Claude writes between tool calls for whoever is watching. Their display setting is in beta, so every request sets `thinking.display` to `"updates"` and sends `thinking-display-updates-2026-08-18`. Four habits keep the status line working.

First, never trim a response before it goes into history. After each call we run:

```python
messages.append({"role": "assistant", "content": response.content})
```

A progress update is a thinking block and follows the same rule as the others. Returning the block is what gives Claude its full note on the next request.

Second, when users ask for more narration, edit the system prompt before anything else. Name the moments at which an update is wanted, such as before the first tool call and at the end. Claude Sonnet 5.6, like the other supported models, writes fewer updates at higher effort and in long chains of calls, so revisit the wording whenever you raise effort or add steps.

Third, keep the reminder logic. A turn can go quiet even with a good system prompt. Our loop counts the tool-calling steps that pass with no update, and once the count reaches the limit we chose, it sends a turn-scoped system message that asks Claude for one.

Fourth, don't treat every gap in the stream as a bug. We stream responses, and a pause of several seconds before a progress update is normal. A silent run of steps calls for a reminder, while a few seconds of waiting ahead of an update calls for nothing.